Once Claude had the result of the `cancel_order` tool, it requested no further tools and answered with one text block confirming the cancellation of order O1. This is what the sample output shows in the Claude Cookbook recipe "Creating a customer service agent with client-side tools" (April 3, 2024), a Python example using the `anthropic` SDK and `claude-opus-5-5`. Its `chatbot_interaction` function keeps handling tool calls only under this condition:

```python
while response.stop_reason == "tool_use":
```

The loop ended, and the function printed and returned the text as its final response, because the new stop reason was `end_turn`.